`baseUrl(...)` on the `HttpRequest` builder sets the base URL of a request, and the Claude Java SDK for API version `2026-10-21` requires that call whenever you construct an `HttpRequest` by hand. This example creates a GET request with `https://api.anthropic.com` as its base URL; leaving the call out makes `build()` throw an `IllegalStateException`.

```java
HttpRequest request = HttpRequest.builder()
    .method(HttpMethod.GET)
    .baseUrl("https://api.anthropic.com")
    .build();
```